**Q: Hi! Besides the main plan, our Zoom integration has to add, change and cancel the extra plans on accounts. What scopes should I be looking at?**

Zoom Billing calls these "additional plans," and three endpoints handle them. According to the granular OAuth scopes reference in the Zoom plugin for Claude, found under `partner-built/zoom-plugin` in Anthropic's `knowledge-work-plugins` repository, the scopes are:

- Subscribe subaccount to an additional plan: `billing:write:subscribe_additional_plans:master`
- Update an account's additional plan: `billing:update:additional_plans:master`
- Cancel additional plans: `billing:update:cancel_additional_plans:master`

Each is listed with a `:master` scope only, with no `:admin` variant. These scope names are distinct from the base-plan ones, such as `billing:update:plan:master` for Update a base plan.